**Q: Which Claude models can call my tools from code?**

That capability is programmatic tool calling on the Claude API, in which Claude's code calls your tools from a code execution container. These model IDs support it:

- Fable: `claude-fable-5-2`, `claude-fable-5-1`, `claude-fable-5`
- Mythos: `claude-mythos-5-2`, `claude-mythos-5-1`, `claude-mythos-5`, `claude-mythos-preview`
- Opus: `claude-opus-5-6`, `claude-opus-5-5`, `claude-opus-5`, `claude-opus-4-8`, `claude-opus-4-7`, `claude-opus-4-6`, `claude-opus-4-5-20251101`
- Sonnet: `claude-sonnet-5-6`, `claude-sonnet-5-5`, `claude-sonnet-5`, `claude-sonnet-4-6`
- Haiku: `claude-haiku-5-5`

Whichever model you pick, the request must include the code execution tool at version `code_execution_20260120` or later. Claude Haiku 4.5 is absent from the list: it accepts that tool version but lacks support for programmatic tool calling.